**Why some agent updates seem to be missing**

An application that asks Claude Opus 5.6 for a plan and progress updates may display the plan and most brief notes correctly while longer updates never appear. Length explains the gap. The plan and the majority of short updates come back in `text` blocks, but an update exceeding a sentence or two is delivered in a block that holds no text under default settings: a progress-update `thinking` block.